Episode pages on a podcast directory sometimes show an unknown genre, a missing guest name or a blank list of sub-chapters, yet the logs record only successes. The developer had assumed that Claude Opus 4.6 would report any mismatch with the schema.

Three problems in structured outputs on Claude 5.5 and earlier models arrive with no error:

* A string `enum` or `const` value can differ in capitalization.
* An optional property listed before a required one can be skipped, even when the input has a value for it.
* A `"$ref": "#"` outside `$defs` and `definitions` is accepted, but Claude can't nest a value there, so the output is empty or invalid.

Watching for the `schema_enforcement_failed` stop reason won't help, since these models never return it. The directory should compare genres case-insensitively, list optional properties last or make them required, and avoid that root reference.